"Variance" as a root-cause label in `/claude-api hillclimb` comes from comparing two quantities: the pass/fail flips seen between eval runs of identical code, and the score delta from one round to the next. The label applies when the flips are as large as the delta. The lever currently being tuned in the Claude-powered app has then hit the noise floor. The response is to report the best result so far and offer either more reps (repeated runs of the cases) or a different target.